An IT security manager at a research institute gets two questions in one week: who should be allowed into the new AI system, and whether a chemist may paste unpublished proprietary results into a public chatbot. Two components of the AI governance framework in Anthropic's Enterprise AI Transformation Guide for Life Sciences address them. Access controls determine who can use AI systems and what data they can reach, with role-based permissions aligned to responsibilities and data sensitivity. Each person's access follows from the job and from how sensitive the data is. Usage guidelines clarify acceptable applications and explicitly prohibit problematic ones. The guide gives examples of what to prohibit: putting confidential IP (intellectual property) or patient data into public AI models, and making consequential decisions without human review. The chemist's request matches the first example, so the written guidelines should rule it out explicitly.